A sector specialist joining a coverage launch was handed the pages on the company's market and competitors, and she needed to know how much visual material to prepare. In the initiating-coverage report template from Anthropic's `anthropics/financial-services` repository, that material belongs to the Industry Overview section, pages 25-30, which lists six charts. Market size evolution appears as an area chart with CAGR, the compound annual growth rate. The competitive landscape is a 2×2 map. Market share is shown twice, once as a pie chart and once as a line chart of its evolution over time. The final two items are TAM (total addressable market) segmentation and industry trend charts, for which the template names no specific chart type. She gathered market-size history, share data and segment figures to feed all six.